A Model Context Protocol (MCP) client should be able to use just the pieces of the protocol that it needs and skip the rest. That becomes possible once each component carries one well-defined responsibility, which also makes MCP more modular, more flexible and easier to understand. This reasoning, tied to the "pay as you go" principle, is why SEP-2575, "Make MCP Stateless", separates the concerns that the old initialization handshake combined. The proposal was created on 2025-06-18 and has Final status.